Members of a coworking space chat with an assistant built in Go. The building's remote tool server can list free rooms, book them, cancel them and change door codes. For the first release the developer wants only the listing tool available, and has been asking for that in the prompt.

The Claude API's MCP connector (beta), which connects a request to an MCP server's tools, has an allowlist mode for this. With the Anthropic Go SDK, set `DefaultConfig` on the `BetaMCPToolsetParam` so that tools are disabled by default, then enable each wanted tool in `Configs`.

```go
{OfMCPToolset: &anthropic.BetaMCPToolsetParam{
    MCPServerName: "building",
    DefaultConfig: anthropic.BetaMCPToolDefaultConfigParam{Enabled: anthropic.Bool(false)},
    Configs: map[string]anthropic.BetaMCPToolConfigParam{
        "list_free_rooms": {Enabled: anthropic.Bool(true)},
    },
}},
```

This entry goes in `Tools` on `client.Beta.Messages.New`. The same request lists `building` in `MCPServers` and passes `anthropic.AnthropicBetaMCPClient2025_11_20` in `Betas`.